**Keeping reply capture out of production runner images**

An `E2E_REPLY_DIR` variable set by mistake on a production Claude Code self-hosted runner would cause the final reply of each session to be saved to disk, provided the directory exists and the image contains the end-to-end capture Stop hook. Leaving that hook out of production images removes the possibility. The same disk writes do no harm on a disposable CI runner, so restrict `e2e-stop-hook-capture.sh` to runners serving the test environment. Self-hosted environments are a public beta for Team and Enterprise plans.